The Tango server, according to its listing in the Claude marketplace, gives AI agents access to federal procurement competitive intelligence. The listing describes that intelligence as "reliable" and "LLM-friendly," where LLM stands for large language model. It also states the intended benefit, which is that procurement professionals "can focus on delivering on mission." These descriptions are the listing's own claims about Tango.